**Permitted fallback models and the refusing model's thinking**

The permitted fallback models, which can take over when a Claude model refuses a request, are all unable to read the refusing model's thinking blocks. Under preserved thinking, the fallback model therefore answers without that reasoning. The loss is temporary. Once the conversation is back on the model you asked for, Claude reads its own thinking and the fallback model's thinking. Keep sending the whole conversation, noting that a turn holding a `fallback` block has its own rule.